Preview, auto-join and camera choice are all settled before the Zoom Contact Center video interface appears in the Zoom plugin's Android sample. Auto-join on video creation is set off with `service.setAutoJoinWhenVideoCreated(false)`, and the backward-facing camera default is set off with `service.setUseBackwardFacingCameraByDefault(false)`. Ahead of those two, the preview is set with `service.setVideoPreviewOption(VideoPreviewOption.ZmCCVideoPreviewOptionDefault)`. Only later does the code call `service.fetchUI()`. These settings belong to the video pattern in the plugin's Contact Center skill, in the GitHub repository anthropics/knowledge-work-plugins.